**Example: `model`, `availableModels`, `enforceAvailableModels` and `env` together in Claude Code**

These Claude Code settings combine four keys:

```json
{
  "model": "claude-sonnet-5",
  "availableModels": ["claude-sonnet-5", "haiku"],
  "enforceAvailableModels": true,
  "env": {
    "ANTHROPIC_DEFAULT_SONNET_MODEL": "claude-sonnet-5"
  }
}
```

The result is that users start on Sonnet 5, the `/model` picker is limited to Sonnet 5.x and Haiku, and the Default option resolves to a model on the allowlist. Without `enforceAvailableModels` or the `env` block, a user who selects Default gets the runtime default rather than the version pinned in `model`.